Events that all land at the end of a turn, instead of while it unfolds, mean a proxy is buffering the SSE (server-sent events) response. That is the diagnosis given for the road trip planner, Anthropic's Next.js quickstart that streams a Claude Managed Agents session to the browser. Its advice for this symptom is to start on localhost, using `next dev` directly.